**Q: We run Claude Managed Agents self-hosted, and our agents need to call an internal MCP server behind OAuth. Where do the access tokens come from, and which side do I configure?**

You configure two systems. A self-hosted Claude Managed Agents deployment signs a workload authorization grant, which is a JSON Web Token (JWT), and trades it at your OAuth authorization server for an access token. That token is what the MCP server receives.

The authorization server's administrator has to trust the deployment's issuer URL and key set, check each grant, and issue the tokens. The MCP server's owner has to publish metadata naming that authorization server and validate each token before acting on a request. The flow needs both sides set up.